**What `/plugin` and `claude plugin list` show for a blocked skills-directory plugin**

`/plugin` and `claude plugin list` display neither a plugin nor an error when managed settings make Claude Code skip a plugin folder in `~/.claude/skills/` or a project's `.claude/skills/`. The plugin's `/<name>:<skill>` commands, agents, hooks, and MCP servers are all missing. One piece can survive: unless skills are among the locked kinds of customization, a `SKILL.md` at the folder's root loads as a plain skill. Then `/<name>` still works, and the **Installed** tab of `/plugin` lists the skill under **Skills**.